**Status-to-exception lookup for C# callers of the Claude API**

Given a failed Claude API request in C#, the status determines which exception the Anthropic C# SDK uses. A handler for any 4xx status can target `Anthropic4xxException`, since each 4xx exception inherits from it, while the SDK's base class is `AnthropicApiException`.

| Failure | Exception |
|---|---|
| 400 | `AnthropicBadRequestException` |
| 401 | `AnthropicUnauthorizedException` |
| 403 | `AnthropicForbiddenException` |
| 404 | `AnthropicNotFoundException` |
| 422 | `AnthropicUnprocessableEntityException` |
| 429 | `AnthropicRateLimitException` |
| 500 and above | `Anthropic5xxException` |
| Network | `AnthropicIOException` |